**Briefing: the Tableau plugin in the Claude marketplace**

The Claude marketplace includes a plugin named Tableau, listed at https://claude.com/marketplace/plugins/tableau. Its maker is Salesforce, Inc., and the listing carries the label "Anthropic verified." Two companies therefore appear on the page in different roles: Salesforce, Inc. is credited with making the plugin, and Anthropic is named in the verification label.

The listing describes the plugin in one sentence: "Explore Tableau content and generate/modify Tableau workbooks through the hosted Tableau MCP server." That sentence covers three activities.

1. **Exploring.** A user can explore Tableau content.
2. **Generating.** A user can generate Tableau workbooks.
3. **Modifying.** A user can modify Tableau workbooks.

The first activity applies to Tableau content, while the second and third apply to workbooks specifically. Because it can generate and modify workbooks, the plugin is not limited to looking at material that is already there.

The route that the listing names for this work is the Tableau MCP server, which it describes as hosted.